Claude for Word is deployed to an organization by an admin through the Microsoft 365 Admin Center (admin.microsoft.com):

1. Go to Settings, Org Settings, User owned apps and services, and turn on "Let users access the Office Store".
2. Open Settings, Integrated apps, Add-ins.
3. Search Microsoft AppSource for "Claude for Microsoft 365".
4. Assign the add-in to the organization or to specific users or groups.

If Office Store access is disabled, the deployed add-in may not appear for users. Deployment fails for admin roles activated through Microsoft Entra Privileged Identity Management.